The resource called `RetentionBucketPolicy` holds the bucket policy in Anthropic's Enterprise Frontier Safeguards (EFS) CloudFormation template for a customer-held Amazon S3 bucket. It carries two retention attributes:

```yaml
RetentionBucketPolicy:
  Type: AWS::S3::BucketPolicy
  DeletionPolicy: RetainExceptOnCreate
  UpdateReplacePolicy: Retain
```

With these settings the policy stays on the bucket after the stack is deleted. Its statements therefore keep applying, including `NobodyHardDeletesSlabVersions`, which blocks permanent deletion of versions under `slab/` and `safeguards-data/slab/` and must be removed before the bucket can be emptied.